A help desk technician gets three tickets in one morning. A Mac user sees a security warning while adding a tool to Claude Desktop, a Linux user gets a permission error, and a third employee on a company-managed machine is blocked with a similar message.

All three involve desktop extensions, the single-click packages that install local MCP (Model Context Protocol) servers, and the remedy depends on the environment. On macOS, the user who receives security warnings checks System Preferences > Security & Privacy. On Windows and Linux, the technician makes sure Claude Desktop has the permissions needed to access the required directories. In an enterprise environment, the technician verifies that the organization's policies actually enable desktop extensions.